# Worked example: answering Claude's questions in a Python terminal app

This script uses the Python Claude Agent SDK to help pick a mobile tech stack. Clarifying questions arrive in `can_use_tool` under the tool name `AskUserQuestion`.

```python
import asyncio

from claude_agent_sdk import ClaudeAgentOptions, ResultMessage, query
from claude_agent_sdk.types import PermissionResultAllow


def parse_response(response: str, options: list) -> str:
    try:
        indices = [int(s.strip()) - 1 for s in response.split(",")]
        labels = [options[i]["label"] for i in indices if 0 <= i < len(options)]
        return ", ".join(labels) if labels else response
    except ValueError:
        return response


async def can_use_tool(tool_name, input_data, context):
    if tool_name != "AskUserQuestion":
        return PermissionResultAllow(updated_input=input_data)  # example only
    answers = {}
    for q in input_data.get("questions", []):
        print(f"\n{q['header']}: {q['question']}")
        for i, opt in enumerate(q["options"]):
            print(f"  {i + 1}. {opt['label']} - {opt['description']}")
        reply = input("Your choice: ").strip()
        answers[q["question"]] = parse_response(reply, q["options"])
    return PermissionResultAllow(
        updated_input={"questions": input_data.get("questions", []), "answers": answers}
    )


async def prompt_stream():
    yield {
        "type": "user",
        "message": {"role": "user", "content": "Help me decide on the tech stack for a new mobile app"},
    }


async def main():
    async for message in query(
        prompt=prompt_stream(),
        options=ClaudeAgentOptions(can_use_tool=can_use_tool),
    ):
        if isinstance(message, ResultMessage) and message.subtype == "success":
            print(message.result)


asyncio.run(main())
```

Each question is printed with its header, its text and a numbered list of options. Typing `2` records the second option's label. On a `multiSelect` question, `1, 2` records both labels as one string separated by `", "`; an array of labels is an equally valid value. Input that is not numeric, such as `jquery`, is stored unchanged as a free-text answer.

The callback returns `PermissionResultAllow` on both paths. For questions, `updated_input` holds the original `questions` and the `answers` mapping. Every other tool is auto-approved with its input untouched, which is a simplification for this example.

The prompt is an async generator that yields one user message, and the final text is printed from a successful `ResultMessage`. On SDK versions before 0.2.140, also register a `PreToolUse` hook that returns `{"continue_": True}`, which keeps the input stream open for `can_use_tool`.